**There are two IDs on `workflow_run.phase_ended`. Which is for what, and can I trust the phase order?**

For a workflow run in Claude Managed Agents (beta), a phase is a named stage. `workflow_run_phase_id`, present on both `workflow_run.phase_started` and `workflow_run.phase_ended`, identifies the phase: find it in the `phases` list of `workflow_run.created` to get the name, which phase events omit. `phase_started_id`, only on the end event, holds the `id` of the start event being closed.

On order: phases run one at a time, as listed, each at most once, but the API makes no guarantee of that. Your code should cope with more than one open phase, a phase absent from `phases`, and a listed phase that never starts, even when the run completes.